`changed` and `renewed` are separate `action` values on an Anthropic Compliance API `org_security_control_attestation_updated` activity, but Open Cybersecurity Schema Framework (OCSF) 1.6.0 events give them the same numbers: `activity_id` `3` (Update) and `type_uid` `300403`. Since the numbers are shared, the mapping copies `action` unchanged to `unmapped.action` as well. A renewal looks like this:

```json
{
  "activity_id": 3,
  "type_uid": 300403,
  "unmapped": { "action": "renewed" }
}
```